Claude Desktop expects the proxy variables and the `CLAUDE_CODE_CLIENT_*` and `NODE_*` TLS variables (`CLAUDE_CODE_CLIENT_CERT`, `CLAUDE_CODE_CLIENT_KEY`, `CLAUDE_CODE_CLIENT_KEY_PASSPHRASE`, `NODE_EXTRA_CA_CERTS`, `NODE_TLS_REJECT_UNAUTHORIZED`) in settings that depend on the session type:

* Local, SSH or WSL Code tab session signed in through claude.ai: any settings file
* Code tab on a third-party provider: managed settings or `~/.claude/settings.json`, with Claude Code v2.1.217 or later
* Cowork on your machine: managed settings, with Claude Code v2.1.217 or later